ory-build-agent, a skill in the Ory Agent Plugin for Claude Code, helps a user build their own AI agent with three properties. The agent authenticates the user, authorizes every tool call against Ory Permissions, and records structured activity. The skill achieves this by dropping `@ory/argus` directly into the Claude Agent SDK.